An engineering manager asks Jonas to change how much traffic the staging workspace in their Anthropic organization may send. He writes the Go call, passes the workspace ID as the string argument out of habit, and a reviewer flags the line.

The reviewer is right. In the Anthropic Go SDK, `client.Organization.Workspaces.RateLimits.Update` updates one workspace rate limit, and its positional string is the rate limit ID, not the workspace ID. Both IDs are strings, so the Go compiler accepts the mix-up. The remaining argument is an `anthropic.OrganizationWorkspaceRateLimitUpdateParams` value. The method sends POST /v1/organizations/workspaces/{workspace_id}/rate_limits/{rate_limit_id} and returns `(*anthropic.WorkspaceRateLimit, error)`. The sibling `RateLimits.List` method is the one whose string argument is the workspace ID.

```go
var params anthropic.OrganizationWorkspaceRateLimitUpdateParams // populate before calling
limit, err := client.Organization.Workspaces.RateLimits.Update(ctx, rateLimitID, params)
```